Marek maintains his company's authorization server and likes to build from standards documents. While preparing to accept requests from Claude in Slack, he notices that a detail in the public draft he is reading doesn't match what Anthropic publishes about the token.

The identity token that Claude Tag presents through Federated agent access is based on the Workload Authorization Grant draft specification, `draft-carleton-workload-authz-grant`, available at `https://datatracker.ietf.org/doc/draft-carleton-workload-authz-grant/`. Where the draft and Claude Tag's identity token reference differ, the verifier should be configured from the Claude Tag reference.

Marek therefore takes his pinned values from Claude Tag: the issuer `https://identity.anthropic.com/agents`, ES256 as the only signing algorithm, and a `typ` header of either `oauth-wag+jwt` or `JWT` for an authorization server. He also checks the token's subject (`sub`) every time, since a single issuer serves all Claude Tag organizations.